To check whether someone has already reported a bug that you found in the Claude Code VS Code extension, or to file it yourself outside the editor, go to GitHub. The issue tracker of the `anthropics/claude-code` repository lets you both look up known bugs and submit a new one. Its address is https://github.com/anthropics/claude-code/issues.